`MODE_REFRESH` is the one-line reminder in Anthropic's Python example of an orchestration mode, the Claude API session switch for default parallel subagent fan-out. The full activation text, `MODE_ENTER`, goes out once when the mode turns on. From then on only this refresher repeats, after several user turns, at the interval in `TURNS_BETWEEN_REFRESHERS`. Both are mid-conversation system messages, which require model and platform support.

```python
TURNS_BETWEEN_REFRESHERS = 10
MODE_REFRESH = "Orchestration mode is still on. Use the Workflow tool; see its standing consent section."
```